The Anthropic Computer Use Demo offers a second Bedrock option, which authenticates with an access key and secret. Three credential variables, `AWS_ACCESS_KEY_ID`, `AWS_SECRET_ACCESS_KEY` and `AWS_SESSION_TOKEN`, are exported on the host and passed to `docker run` together with `API_PROVIDER=bedrock` and `AWS_REGION=us-west-2`. The first option, which uses an AWS profile, is the suggested one.

```bash
export AWS_ACCESS_KEY_ID=%your_aws_access_key%
export AWS_SECRET_ACCESS_KEY=%your_aws_secret_access_key%
export AWS_SESSION_TOKEN=%your_aws_session_token%
docker run \
    -e API_PROVIDER=bedrock \
    -e AWS_ACCESS_KEY_ID=$AWS_ACCESS_KEY_ID \
    -e AWS_SECRET_ACCESS_KEY=$AWS_SECRET_ACCESS_KEY \
    -e AWS_SESSION_TOKEN=$AWS_SESSION_TOKEN \
    -e AWS_REGION=us-west-2 \
    -v $HOME/.anthropic:/home/computeruse/.anthropic \
    -p 5900:5900 \
    -p 8501:8501 \
    -p 6080:6080 \
    -p 8080:8080 \
    -it ghcr.io/anthropics/anthropic-quickstarts:computer-use-demo-latest
```